Equity raised by a modeled company has to show up consistently in two places and across the first two periods. Whatever amount is recorded as equity issuance under cash from financing equals the movement in Common Stock/APIC (additional paid-in capital) on the balance sheet. Likewise, beginning equity in Year 1 equals the equity raised in Year 0. Both links, labelled "Equity Raise" and "Year 0 Equity", come from `formulas.md`, the formula reference for the 3-statement-model skill in Anthropic's anthropics/financial-services GitHub repository.